With a leadership meeting tomorrow, an operations analyst has pages of rollout data and no slides. Maggie Flinn, Lead Program Manager at HubSpot, uploads raw analysis to Claude Cowork with a clear ask, such as "8 slides, cut the granular data, spotlight adoption momentum, end with three asks." She gets a narrative arc with speaker notes, and said its structure and framing are usually 80 to 90% usable. She reworks the parts that need her own context, like whether the asks are realistic given actual resourcing constraints. Flinn does not take the first output and run. She follows up with requests like "flag where I'm under-resourced" or "reframe this as an ask instead of a status update," and said each round sharpens it.